# Architecture decision record: keep batching on in our browser agent

**Status:** accepted. **System:** a Messages API agent on `claude-opus-5-6` with the browser use tool (`browser_toolset_20260801`), a client toolset whose calls our executor runs.

**Question.** Should Claude be allowed to send several member calls in one turn, or be limited to one?

**Option A: batches.** A turn with multiple calls is a batch action, for instance `left_click` on `ref_3`, `type` with `{"text": "install"}`, and `key` with `{"text": "Enter"}`. On the wire it looks the same as parallel tool use. Execution is what differs: the calls run one after another in the order given, never concurrently, and the first failure ends the run.

**Option B: single calls.** Setting `disable_parallel_tool_use` to `true` in `tool_choice` caps Claude at one member call per turn. It exists for executors that can manage only one call per round trip, and the price is a larger number of round trips.

**Decision.** Our executor can run a sequence, so we take Option A.

**Consequences.**

- We do not capture the screen after each call. `claude-opus-5-6` typically closes a batch with an observation of its own: `screenshot`, `read_page`, or `get_page_text`.
- We may add a new screenshot or accessibility tree to the batch's final result as one more content block, which spares a round trip.
- Tab management is the exception. A `new_tab`, `switch_tab`, `close_tab`, or `list_tabs` result consists of a single `browser_state` block (the block that reports tab information) and allows no text or image beside it. When such a call ends the batch, the observation goes on the last result from a different member.
- On other members' results, `browser_state` is an optional addition, as when Enter loads a page and the URL changes.